A user of Anthropic's `employment-legal` plugin may have a completed configuration left at the old cache location, `~/.claude/plugins/cache/claude-for-legal/employment-legal/*/CLAUDE.md`. That file can be carried forward to `~/.claude/plugins/config/claude-for-legal/employment-legal/CLAUDE.md` under two conditions: it must be populated, with no `[PLACEHOLDER]` markers, and the config path must not already hold it. The instruction to make the copy, and to report the migration to the user, is part of the `cold-start-interview` skill in the claude-for-legal repository.